A teaching assistant inherited a lab virtual machine from a student who left no notes, and he has no idea how its Linux system was put together. Claude Code installed on it, then failed with an error about a missing shared library named `ld-linux-x86-64.so.2`. That error can mean the installer picked the wrong binary variant, since Claude Code has one build for glibc systems and another for musl systems. Before reinstalling anything, he needs to know which C library (libc) the machine runs on.

One command answers the question:

```bash
ldd --version 2>&1 | head -1
```

When the printed line mentions `GNU libc` or `GLIBC`, the system uses glibc. When it mentions `musl`, the system uses musl. The result tells him which Claude Code binary belongs on the machine and therefore which repair applies.